**Am I right that the closing checklist in Claude's Corporate Legal plugin picks up new items as diligence goes along?**

Yes. The marketplace listing calls the closing-checklist component of the Corporate Legal plugin "self-updating": it ingests new items from diligence findings and from schedule builds, and it tracks their status. The component's purpose is to show what is blocking a deal's close. To do that, it maintains the closing checklist with three things in view: status, the critical path and the number of days to close.